**How to Make a 3D Model with the SketchUp Connector for Claude**

These steps follow the workflow that Trimble SketchUp describes for its connector in the Claude marketplace.

1. **Set up the connector.** Model creation comes after setup. The marketplace listing carries an "Add to Claude" link.

2. **Decide what to build.** The subject might be a room addition, a piece of furniture or a site concept. Describe it to Claude, and Claude will generate models for you to open, refine and share.

3. **Choose your input.** Once the connector is set up, you can ask Claude to create a SketchUp model from text prompts, from images or from other inputs. Typed descriptions are one route among several.

4. **Look at the result.** There are two places to view a model. You can preview it in Claude, or you can open it in SketchUp to evaluate it, iterate on it or modify it manually.

5. **Refine the model.** Keep iterating with Claude and SketchUp to refine versions of the model as desired.

Suppose you want a bookshelf. After setup, you could write a text prompt that describes the bookshelf, preview what Claude generates, and then ask Claude for a revised version. If you prefer to make a change yourself, you could open the model in SketchUp and modify it by hand. The finished model is one that you can share.